**When the Console can't select a replacement service account**

Contacting Anthropic support is the way out when an Admin can't pick a new operator service account for a Claude Platform OAuth app that has lost its old one. This happens in the Linked billing beta when two things have been archived: the operator service account that billed customers, and the app's default workspace in which customers' own access tokens run. With both archived, the Claude Console has no way to make the selection.